**Comparing discounted Claude spend with list-price spend**

A finance report often needs both what Claude usage costs at list prices and what it costs after discounts. The list-price figure is `list_amount`. The discounted figure, taken before any credits are applied, is `amount`. Both sit next to `requests` and `currency`, whose value is always `"USD"`. These four fields make up each row's `cost` object in responses from `GET /v1/organizations/analytics/cost`, in the Usage and Cost Analytics API (beta).